Nine warning signs can point to a wrong paycheck: a new name lacking a hire record, a worker paid last period who is now absent, paid time off exceeding the balance, overlapping or duplicate entries, a rate changed since the previous run, hours far over schedule, no hours for a regular worker, overtime beyond someone's usual pattern (shown with both figures), and missed punches or clock-outs. Claude surfaces each with name, date and the specific problem. Anthropic's payroll-prep skill, in its small-business plugin, treats this check as its central step.